`Nothing reads the output any more` is a stderr message from a non-interactive Claude Code run (`claude -p`). It can appear when a program passes the `--input-format stream-json` flag and closes both stdin and stdout. In that situation, background commands and Monitor watches can stop before they finish or time out. To let them finish, the program should keep reading stdout until the run exits.